**Old messages are gone, so where can a cache breakpoint go?**

After an application replaces a long Claude history with a summary, `messages` begins with a single `compaction` block, and the earlier messages are removed. A developer using prompt caching can put a breakpoint right after that summary. On-demand compaction, in beta on select models with the `compact-2026-09-04` header, works with prompt caching through the block itself: the breakpoint is placed after the summary when the block has `cache_control` set on it.